Teams often defer modernizing a codebase because doing the work would hold up more urgent projects, and that near-term price is too high. Anthropic claims that the trade-off between updating old code and shipping new features can be avoided. The approach it puts forward is agentic code modernization, which relies on agentic coding tools, and the case for it appears in Anthropic's Code Modernization Playbook.